Entries of type `org_user_trusted_devices_revoked` come from two places in a Claude Enterprise organization: a completed sign-out of a member through the Admin API (a beta capability), and the **Sign out everywhere** action on the Members page. Owners see the event in the audit log export that they download in claude.ai. Organizations with the Compliance API also get it in the Activity Feed, where it includes counts of the trusted devices and sessions that the request ended.